**Worked example: reading a `mouse_move` call in the Claude Messages API**

Suppose an application using the `computer` toolset of the Claude Messages API receives the tool use block below. Its type is `ComputerMouseMoveToolUseBlock`. The `id` and the numbers are sample values, and the block's `caller` field is not shown in this excerpt.

```json
{
  "type": "tool_use",
  "id": "example_id-1",
  "input": {
    "coordinate": [640, 360]
  },
  "name": "mouse_move",
  "toolset_name": "computer"
}
```

1. Start with `type`. The value `"tool_use"` is the default for this field and marks the block as a tool call.
2. Check `id`. It is a string matching `^[a-zA-Z0-9_-]+$`, and `example_id-1` fits that pattern.
3. Read `toolset_name` and `name` together. They identify the `mouse_move` tool of the `computer` toolset.
4. Interpret `input`, which here is a `ComputerMouseMoveInput`. Its `coordinate` field is an array with `minItems` 2 and `maxItems` 2, so it holds exactly two numbers. The order is (x, y), with x counted in pixels from the left edge and y in pixels from the top edge. The target is therefore 640 pixels from the left and 360 pixels from the top.
5. In the full block, look at `caller`. This `ToolUseCaller` value tells whether the model invoked the call directly or a server tool invoked it on the model's behalf.

The action moves the cursor to that point. According to the tool's description, `mouse_move` is only for hovering without clicking, and in other cases a click action should be used directly.